**Empty string in a response: sent by the API or not?**

*I expected a `null` in a Claude API response to come through as `nil` in Go. With the Anthropic Go SDK I get `""`. What's going on?*

Response structs in this SDK use ordinary value types, with no pointers or wrappers, so there is no `nil` to receive. A property that is `null` or absent leaves the field at its zero value. Take an illustrative `Animal` struct with `Name string`, `Owners int` and `Age int`:

```go
raw := `{"owners": 1, "name": null}`
var res Animal
json.Unmarshal([]byte(raw), &res)

res.Owners // 1
res.Name   // "" (null)
res.Age    // 0 (missing)

res.JSON.Owners.Valid() // true
res.JSON.Name.Valid()   // false
```

To learn whether a value was really supplied, call `.Valid()` on the matching entry of the struct's `JSON` metadata field.